Before changing anything in a newly opted-in AWS account, an engineer on a real-estate listing generator wants a yes-or-no answer for each Claude model that the product calls: will it still work once the account stops allowing stored requests and responses?

The setup for offering zero data retention (ZDR) to end customers on Amazon Bedrock includes that check. For each model, send the request titled "Check a model's effective mode and allowed modes" in AWS's data retention guide. Only the `bedrock-mantle` endpoint has it. Then read `allowed_modes`. When it includes `none`, the account can use that model with ZDR. When `none` is absent, leave the account's retention mode unchanged and contact your Anthropic account team.

An account or project that serves Claude Fable skips the check and goes to the account team directly, because `none` can block Claude Fable.